An engineer at a small fitness studio is adding live classes to the studio's iOS app. He is unsure whether to ask for camera and microphone access early or to set up the meeting library first.

The Meeting SDK iOS lifecycle workflow in the Zoom plugin, a partner-built plugin in the anthropics/knowledge-work-plugins repository, settles the order. Its first step is app launch and permission strategy. That step covers camera and microphone permissions and, as an optional part, preparing the share path. SDK initialization and auth callbacks are the second step and come after it.

So the engineer plans camera and mic permissions as part of app launch, decides whether his classes need the optional share path preparation, and then moves on to initializing the Zoom Meeting SDK and handling its auth callbacks.